Checking out a pull request, viewing it, reading its diff, delegating a review, asking the user a question and posting the result each need a tool. The `review-pr` command in the anthropics/claude-cookbooks repository names the tools it permits: `Bash(gh pr checkout:*)`, `Bash(gh pr view:*)`, `Bash(gh pr diff:*)` and `Bash(gh pr review:*)` for pull request commands, `Bash(git diff:*)` and `Bash(git log:*)` for git, plus `Task`, `AskUserQuestion`, `Read`, `Glob` and `Grep`. This list sits in the frontmatter of `.claude/commands/review-pr.md` under the key `allowed-tools`.